Claude Desktop's offer to keep a renamed or moved folder connected to a cloud session isn't made on Windows, Linux, or macOS 13 or earlier. It also isn't made if you last connected the folder with a version of Claude Desktop that doesn't have this prompt, even if you've updated since. In these cases Claude can't reach the folder, and you need to connect it to the session from its new location.